**Ordering of `log_keys` in the transparency log key set**

`log_keys` is the array of checkpoint verification keys returned by `GET /v1/compliance/transparency_log/keys`, an endpoint of the Compliance API's Access Transparency transparency log (beta). The array is never empty. ECDSA keys are listed first, and keys of other algorithms come after them. Inside each algorithm's group, the first entry is the key that signs new checkpoints (the log's signed statements of size and root hash), and the remaining keys follow with the newest first.